A podcast-directory submission tool on `claude-fable-5-1` has a routine that lists open tabs. When the browser process was unreachable, the developer had that routine raise `ToolError`, hoping Claude would see a polite message and retry. The job halted instead.

In the browser toolset of the Claude Python and TypeScript SDKs (beta), the state report is special. If `_browser_state` (`browserState` in TypeScript) raises anything, a `ToolError` included, the SDK raises `ToolsetUsageError`. The same error covers three further situations: a toolset configuration error, a misuse of the SDK during a call, and a call made after `close`.

Claude reads nothing in these cases and the run stops. Neither the tool runner nor `tool_result` (`toolResult` in TypeScript) catches `ToolsetUsageError`, so it propagates to the code that called them. That calling code is where the developer should handle it.